**Q: Listing telemetry destinations on the Claude API only gives me 20 back. Is that a hard cap?**

No, 20 is only the default page size. The List Telemetry Destinations endpoint (`GET /v1/organizations/telemetry_destinations`) takes an optional `limit` query parameter that sets how many destinations come back per page. It is an int32 value, and anything from 1 to 1,000 is accepted. When you omit `limit`, each page holds 20.

To fetch up to 1,000 in one request:

```bash
curl "https://api.anthropic.com/v1/organizations/telemetry_destinations?limit=1000" \
    -H 'anthropic-version: 2026-10-21' \
    -H "Authorization: Bearer $ANTHROPIC_API_KEY"
```

If more destinations remain than fit on the page, follow the `next_page` cursor from the response to get the rest.